A language-school booking site has a Java handler that receives event notifications from its scheduling agent. The developer holds the body in one variable and the headers in a map, and needs to know how to hand both over for an authenticity check.

Claude Managed Agents delivers such events as webhooks, and the Java SDK's `unwrap` method in the `beta()` namespace takes both pieces in one `UnwrapWebhookParams` object. The header map, typed `Map<String, List<String>>`, is first copied into the SDK's `Headers` class with `putAll`. The two imports come from different packages.

```java
import com.anthropic.core.UnwrapWebhookParams;
import com.anthropic.core.http.Headers;

var webhookEvent = client.beta().webhooks().unwrap(UnwrapWebhookParams.builder()
    .body(rawBody)
    .headers(Headers.builder().putAll(requestHeaders).build())
    .build());
```

`rawBody` is the request body as it arrived. The call checks signature and timestamp and returns the parsed event, or throws `AnthropicWebhookException`.